**Filling in a platform comparison sheet. What status do I put for Claude's PDF support on each one?**

Write "stable" in every row. Seven platforms list the feature with that status: the Claude API, Amazon Bedrock, Amazon Bedrock (bedrock-runtime), Claude Platform on AWS, Claude Models on Google Cloud (Anthropic managed), Claude Models on Google Cloud (Google managed), and Microsoft Foundry.

Add a notes column too, because stable doesn't mean identical. Both Bedrock entries and the Google-managed Google Cloud entry accept a PDF only as base64-encoded data. On Microsoft Foundry, pointing to a PDF by `file_id`, the identifier of a file uploaded with the Files API, works only with a Hosted on Anthropic deployment.